**Which edits to a live Linked billing app make the Claude Console ask for domain proof? I'd like our DNS person on standby only when needed.**

Only two: changing the homepage or changing a redirect URI. After either, the Console checks every domain of the app, including ones that you didn't touch, and names each one that no proven domain of your organization covers. A small edit can therefore surface a domain you weren't thinking about.

Local redirect URIs, on `localhost`, `127.0.0.1`, or `[::1]`, aren't checked, yet changing one still sends the app to Anthropic's review. A name or logo change also starts a review, without domain proof. With invoiced billing, no domain check or review follows any change. Linked billing is part of the Claude Platform OAuth beta.